**Organization type needed for Claude Academy enrollment data**

Claude Academy enrollments can be read through the Admin API only with a key that belongs to a Claude Enterprise organization. A key from any other kind of organization is rejected, and switching to one from a Claude Enterprise organization resolves it. On `GET /v1/organizations/academy/enrollments`, that rejection arrives as HTTP 400 with the message `this endpoint is not supported for this organization type`.